**Which companies does Anthropic point to as using AI agents in finance, and what are they getting out of it?**

Verisk and NBIM are the two named in Anthropic's financial services guide to building autonomous AI agents. According to the guide, financial services leaders like these are using AI agents to help millions of customers at once, catch fraud before it happens, and turn weeks-long loan processes into same-day approvals. The claim is Anthropic's, and it describes leaders like Verisk and NBIM as a group. It supports the guide's broader point that teams using AI agents are already turning the industry's pain points, such as operational bottlenecks from manual processes, into competitive advantages.